The event type `session.status_run_started` acts as the trigger for webhook-driven self-hosted workers in Claude Managed Agents, a beta feature (header `managed-agents-2026-04-01`) on the Claude API and Claude Platform on AWS. A self-hosted worker is a process on your own infrastructure that claims queued work items and runs a session's tool calls. You define the endpoint that listens for this event in the webhook settings of the Claude Console, and Anthropic must be able to reach that endpoint. The Python, TypeScript, and Go SDK workers support this pattern. The `ant` CLI worker does not.